`response.stop_reason == "refusal"` is the test that detects a streaming refusal (a stream stopped by a safety classifier) with the Anthropic Python SDK. The `response` comes from `stream.get_final_message()`, called after the loop over `stream.text_stream`. A refusal leads to `messages.pop()`, which drops the user turn, and a notice. Any other result is stored as an `assistant` message.

```python
client = anthropic.Anthropic()
messages = [{"role": "user", "content": "How do I prevent buffer overflows in C?"}]

with client.messages.stream(
    model="claude-opus-5-6",
    max_tokens=1024,
    messages=messages,
) as stream:
    for text in stream.text_stream:
        print(text, end="", flush=True)
    response = stream.get_final_message()

if response.stop_reason == "refusal":
    messages.pop()
    print("\n[This response was stopped. Try rephrasing your message.]")
else:
    messages.append({"role": "assistant", "content": response.content})
```